**Q: So I keep hearing that Claude can work a desktop. Is that basically just clicking on things, or can it do more?**

It covers more than clicks. With computer use enabled, Claude can request actions like these:

- Mouse movements and clicks
- Keyboard input and key combinations
- Taking screenshots
- Scrolling and other interface interactions

Computer use is a form of tool use in which the tool simulates interactions with a computer. Each action above arrives as a tool use request from Claude, and your server performs it in a computing environment that can execute such actions programmatically. Claude learns that these actions are available from the computer tool schema you send, which is expanded automatically into a detailed specification.